# Briefing: the three most critical Zoom Windows SDK problems

**Subject.** The `zoom-meeting-sdk-windows` skill, in the partner-built Zoom plugin of anthropics/knowledge-work-plugins, ranks the most critical issues that came out of real debugging with the Zoom Meeting SDK for Windows.

**First: callbacks do not fire.** The skill traces this to a missing Windows message loop, and it says that this accounts for 99% of issues. A message loop retrieves pending Windows messages and dispatches them. The SDK relies on it to deliver callbacks, which otherwise stay queued. The core of the skill's loop looks like this:

```cpp
while (PeekMessage(&msg, NULL, 0, 0, PM_REMOVE)) {
    if (msg.message == WM_QUIT) {
        g_exit = true;
        break;
    }
    TranslateMessage(&msg);
    DispatchMessage(&msg);
}
```

**Second: build errors.** These are attributed to SDK header dependencies, with `uint32_t` and `AudioType` given as examples. The skill's guide is `troubleshooting/build-errors.md`.

**Third: abstract class errors.** The cause given is missing virtual method implementations. The reference file `references/interface-methods.md` lists the required virtual methods, counted as 6 auth plus 9 meeting methods.

**Sample code on GitHub.** Two Zoom repositories are named in the skill:

- meetingsdk-windows-raw-recording-sample contains the official samples for raw data capture.
- meetingsdk-windows-local-recording-sample shows local recording with Docker. Its link leads to zoom/meetingsdk-windows-local-recording-container-sample, so the listed name and the repository path differ.